**PCB Checker for KiCad: it can export manufacturing files too, not only check the design?**

Correct. According to its listing in the Claude marketplace, the PCB Checker for KiCad plugin lets Claude export several outputs from a KiCad design:

- Gerber and drill files
- a schematic PDF
- a picture of the board
- a parts list

These exports sit alongside the plugin's checking function, in which Claude runs KiCad's own rule checks and tells the user what to fix and where. The listing frames the plugin as something to use before ordering a circuit board.